**I always thought voice assistants run on some lightweight model. Is Claude's voice chat only good for quick questions? Can I use Fable there?**

It isn't limited to quick questions. Voice mode, Claude's beta feature for spoken conversations, can use the same Claude models that you use in text chat, so it can keep up with harder questions too. Which models you can use in voice mode depends on your plan, whether that is Free, Pro, Max, Team, or Enterprise.

Fable is the exception: Claude Fable is not currently available in voice mode.